**How the Browser Toolset Quickstart divides the work**

Claude's browser toolset, identified as `browser_toolset_20260801`, gives the model a set of browser actions. A developer adds a single toolset entry to the `tools` list. From that one entry the model gets each action, such as `navigate`, `read_page` or `left_click`, as a separate tool it can call. The code that carries out those calls in a browser is called a driver.

The Browser Toolset Quickstart, in the `browser-toolset` folder of the anthropics/claude-quickstarts repository on GitHub, is the minimal example of this arrangement built on the Chrome DevTools Protocol (CDP). It comes in Python and TypeScript. Its driver runs to a few hundred lines, controls one Chromium tab over raw CDP and covers five of the toolset's tools. It demonstrates the interface and is not production code.

Three pairs of files make up the project. `run.py` and `run.ts` are where to begin: they build the example driver, give it to the tool runner and print the model's messages. `exercise.py` and `exercise.ts` drive the same toolset with no model involved. `cdp_browser.py` and `cdp-browser.ts` hold the driver itself, written as a subclass of the Anthropic SDK's abstract browser toolset.

The driver's five tools are `navigate`, which returns once the document is parsed; `read_page`, which lists headings, links, buttons and form controls, each labeled with a `ref_N`; `left_click`, aimed by ref or by coordinate; `get_page_text`; and `wait`. It also provides the `browser_state` report for its single tab. Everything else comes from the SDK: the tool schemas, the URL checks that wrap the developer's policy, the refusal of tools the driver doesn't implement, and the tool runner.